Ahead of a budget meeting, Henrik, who heads a discovery department, has to explain where Claude would fit into his scientists' week. He knows where their time goes: reading, troubleshooting protocols, waiting on bioinformatics and making figures.

Claude for Life Sciences has six common research and discovery uses that map onto that list:

- Data analysis and hypothesis generation: synthesizing multi-source data to shorten discovery cycles from weeks to hours.
- Literature synthesis with citations, drawing on abstracts and full papers.
- Protocol optimization, combining literature, successful existing protocols and experimental best practices.
- Single-cell data processing with automated cell population identification, turning days of computational analysis into minutes.
- Experimental design automation, generating literature-informed designs.
- Figure interpretation and analysis, with automated visualization to speed figure creation.

Henrik's department, as a team, would get access through Claude for Work.